# Decision guide: choosing a decomposition technique

Anthropic's finance plugin, in the GitHub repository anthropics/knowledge-work-plugins, includes a `variance-analysis` skill with four techniques for breaking a variance into drivers. The type of line item points to the technique.

**Can the metric be expressed as Price x Volume?** Use price/volume decomposition, which the skill ranks as the most fundamental. Revenue and cost of goods fit here. The volume effect is the difference in volume multiplied by budget price; the price effect is the difference in price multiplied by actual volume.

**Is it a blended rate, such as gross margin, across segments with different unit economics?** Use rate/mix decomposition. The rate effect sums, segment by segment, actual volume times the gap between actual and budget rate. The mix effect sums budget rate times the gap between actual volume and the volume expected at budget mix.

**Is it payroll or another people cost?** Use headcount/compensation decomposition.

**Is it operating expense where price/volume does not apply?** Use spend category decomposition, which divides the variance six ways:

| Category | Examples given by the skill |
|---|---|
| Headcount-driven | Salaries, benefits, payroll taxes, recruiting |
| Volume-driven | Hosting, transaction fees, commissions, shipping |
| Discretionary | Travel, events, professional services, marketing programs |
| Contractual/fixed | Rent, insurance, software licenses, subscriptions |
| One-time / non-recurring | Severance, legal settlements, write-offs, project costs |
| Timing / phasing | Spend shifted between periods vs plan |